Rafael prototypes a quiz generator for his driving-school employer in Go, using his own personal key for the Claude API. The key is scoped to the whole organization, and he isn't sure how a request says which workspace it belongs to.

With the Anthropic Go SDK, the workspace is named in a request header. A personal key or a service account key that is scoped to the organization must be sent along with the workspace ID in the `anthropic-workspace-id` header. The SDK has a per-request option for selecting the workspace, so Rafael can set the ID on each call.

API keys are not the only way in. Workload Identity Federation is also among the authentication options for the Go SDK, which Rafael can weigh when the quiz generator moves from his laptop to a deployed service.